**Refusals and fallback troubleshooting: three problems**

Refusals and fallback troubleshooting on Claude Platform provides fixes for three symptoms: empty responses, repeated refusals, and refusals that no fallback retried. A refusal is a request that a Claude model declined, and a fallback is a retry of it on another model. The third symptom can follow from the model in use. Claude Haiku 5.5 has no server-side fallback, so with `fallbacks: "default"` a request it declines stays declined, and a `fallbacks` list returns a 400 error.